Preparing a workshop on desktop automation, an instructor builds a slide that summarizes the Claude feature her students will use to let Claude see a screen and click. One row is still blank: the feature's data handling status, and which API path that status covers.

The feature is the computer use tool. It is eligible for HIPAA readiness. It is also eligible for zero data retention, where restrictions apply to Covered Models. The applicable endpoint for this data handling eligibility is `/v1/messages`, the Messages API, used with the `computer` toolset or tool.

Her slide can therefore pair the status with the request it describes, a call to `/v1/messages` whose `tools` array declares computer use. On a model such as Claude Opus 5.5, that declaration is `{"type": "computer_toolset_20260801"}`. Claude Managed Agents does not belong in the row, because the computer use tool is not available there.